"How to Apply These Rules" is the part of the Prior Authorization Decision Rubric that sets the order of checks for the Prior Authorization Review Skill in Anthropic's anthropics/healthcare GitHub repository. It tells Claude to follow three steps in sequence. First comes provider verification. Second is code validation, covering CPT/HCPCS procedure and service codes and ICD-10 diagnosis codes. Third is the evaluation of medical necessity criteria. In the default Lenient Mode, a problem at either of the first two steps leads to PENDING.